**Handling each kind of file from the Read tool (TypeScript Agent SDK)**

Text, images, notebooks and PDFs do not come back from the `Read` tool in one shape, so code branches on the result's `type` before touching `file`. Text gives content and line counts, an image (JPEG, PNG, GIF or WebP) or a PDF gives base64, a notebook gives cells, and a `"parts"` result gives a count and an output directory. The TypeScript Agent SDK models these five cases as the `FileReadOutput` union.

```typescript
import type { FileReadOutput } from "@anthropic-ai/claude-agent-sdk/sdk-tools";

function payload(out: FileReadOutput) {
  switch (out.type) {
    case "text": return out.file.content;
    case "image": return out.file.base64;
    case "notebook": return out.file.cells;
    case "pdf": return out.file.base64;
    case "parts": return out.file.outputDir;
  }
}
```